**Q: New to this: where do the RTMP address and stream key go when live streaming from the Zoom Video SDK on Linux? And what options does sharing have?**

A: Live streaming in the C++ Zoom Video SDK for Linux is configured with `ZoomVideoSDKLiveStreamParams`. Its `streamUrl` field takes the RTMP URL, `streamKey` takes the stream key, and `broadcastUrl` takes the broadcast URL. Share options are in a different struct, `ZoomVideoSDKShareOption`, which has two bool fields, `isWithDeviceAudio` and `isOptimizeForSharedVideo`.

```cpp
struct ZoomVideoSDKLiveStreamParams {
    const zchar_t* streamUrl;           // RTMP URL
    const zchar_t* streamKey;           // Stream key
    const zchar_t* broadcastUrl;        // Broadcast URL
};

struct ZoomVideoSDKShareOption {
    bool isWithDeviceAudio;
    bool isOptimizeForSharedVideo;
};
```